**Q: What is the Subframe plugin in the Claude marketplace? Is it something like Figma?**

The comparison comes from Subframe itself: its listing in the Claude marketplace calls it "a free Figma alternative." Subframe is a plugin for designing and editing user interfaces (UI), and it does this through a design canvas that appears in the chat. You can use it to create something new or to redesign something that already exists. The listing names the kinds of work it covers as web and mobile app screens, dashboards and websites. Using the plugin requires a Subframe account.